**`federated_identity_actor` and `federated_actor`**

Two similarly named actor types in Claude Compliance API activity records describe external identities. `federated_identity_actor` is an external workload that authenticated with a verified OIDC token; it carries the `issuer`, `subject` and optional `audience` claims verified from the presented JWT. `federated_actor` is an identity asserted by a cloud-provider gateway or a customer-registered federation issuer, operating without an Anthropic-provisioned account or service account. Its `provider` is AWS, Azure, GCP or OIDC.

```json
{ "type": "federated_identity_actor", "issuer": "...", "subject": "...", "audience": ["..."] }
```